**My understanding is that with a really long agreement, the legal plugin's contract review can tackle the important parts first and still cover the rest. Have I got that right, and what counts as long?**

You have it right. The /review-contract skill in Anthropic's Legal Productivity Plugin treats a contract as very long at 50+ pages. At that length, Claude is told to offer to focus on the most material sections first and then do a complete review. Two details are worth noting. It is an offer to the user, so the skill does not tell Claude to switch to that order automatically. The offer also includes the complete review afterward, so an 80-page vendor agreement would get its most material sections examined first and full coverage second.